Picture two Claude API requests to Claude Sonnet 5.6 that are identical except for one line: the first spells out an adaptive thinking setting, and the second has no thinking setting at all. Both run with the same thinking mode. This equivalence holds for every Sonnet 5+ and Opus 5+ model, where a missing `thinking` parameter means `thinking: {type: "adaptive"}`. Writing the parameter out still has a use on these models, because thinking text is empty by default and `"display": "summarized"` has to be placed inside `thinking` to make it visible.